**Q: A shared build box has settings for several cloud platforms at once. In what sequence does Anthropic's `ant` CLI consider them?**

They are checked after API keys, auth tokens, a named profile and Workload Identity Federation environment variables have all failed to match. The platform steps then run in this order, and the first match wins:

1. Claude Models on Google Cloud (Anthropic managed)
2. Claude Platform on AWS
3. Microsoft Foundry (`ant` 2.6.0 or later)
4. Amazon Bedrock (`ant` 2.15.0 or later)

The active or default profile on disk comes last and is used only when nothing earlier matched. On your box, Google Cloud settings would therefore beat Bedrock settings, and any matching platform would beat the active profile.